Typing out every tool name by hand seemed necessary to the developer of a birdwatching log, whose hosted sightings server offers a long list of lookups. For a first demo he wants Claude to have all of them, and later only some.

No list is needed for the demo. In the MCP connector, a beta Messages API feature for remote Model Context Protocol (MCP) servers, a toolset is the entry in `tools` that selects a server's tools. Its shortest form is:

```json
{"type": "mcp_toolset", "mcp_server_name": "example-mcp"}
```

This enables every tool on the server whose `name` in `mcp_servers` is `example-mcp`, each with default configuration. He substitutes his own server's name.

When the app needs narrower access, the same connector can allowlist specific tools, denylist unwanted ones, or apply custom settings to individual tools.